The global propagator, the OpenTelemetry component that supplies trace context headers, became relevant to the google-cloud-sdk package in Anthropic's TypeScript SDK with version 0.1.0 (2026-10-14). That release added native OpenTelemetry tracing to the client, and with it requests also got trace context headers from the global propagator. The headers apply unless tracing is disabled, which is done by passing `openTelemetry: false` to the client or by setting `ANTHROPIC_OPEN_TELEMETRY=false`.